**Invariants I8 and I9: a plugin's `source` field**

I8 and I9 are two marketplace invariants from `claude-plugins-official`, also applied in the `claude-for-legal` repository, that govern a plugin's `source` value. Under I8, every vendored `source`, written in the form `"./<dir>"`, must point at a directory that contains `.claude-plugin/plugin.json`. Under I9, `source` paths and URLs must contain no shell metacharacters and no `..`. Both rules are layered on top of the schema check.